**How a gifted Claude plan reached its recipient**

A gift of Claude arrived either as a message in the recipient's inbox or as a link handed over by the person who paid for it. Those two routes were the delivery options, named email delivery and shareable link, for Claude gift subscriptions purchased while gifts were on sale. Purchasing is currently unavailable, so the choice applied only to earlier gifts.